`inferenceMaxTokensPerWindow`, `inferenceTokenWindowHours` and `inferenceTokenWarningPercent` are the token cap keys in the managed configuration of Claude Desktop on 3P, the app's third-party deployment. In the app they are labelled "Max tokens per window", "Token cap window" and "Token limit warning", in that order. All three belong to the Limits category, and each of them also works with the Admin Console.